**Q: We have a mixed fleet: Windows 10 desktops, some Server 2022 hosts, and a few laptops in S mode. Any gotchas for Claude Desktop with Claude for Government?**

There are two. The laptops in Windows S mode cannot run Claude Desktop, so leave devices in that mode out of the rollout. For the Windows 10 and Windows Server 2022 machines, the app version matters: deploy Claude Desktop 6.28899.6 or later. On earlier versions, Cowork, the agentic workspace in Claude Desktop, can fail to start on those two operating systems. If you already have an older package staged, check its version number before you assign it to those devices.